**Q: I've wired agents into payment tools before, so I'm assuming OnChainDiligence holds the funds or keys and sends the payment once it passes my policy. Correct?**

No. According to its Claude marketplace listing, OnChainDiligence does not custody funds, hold signing keys or execute payments. Its functions concern inspection and evidence. Agents and developers can use it to inspect a proposed payment against caller-supplied policy, meaning the policy comes from the agent or developer making the call. They can also retrieve signed receipts and independently verify receipt evidence. A proposed payment that has been inspected against your policy is still not sent by OnChainDiligence, because executing payments is outside what it does.